`client.beta.agents.create` in the Python SDK can define a Claude Managed Agents (beta) agent that does its own work while keeping an advisor, a model it consults mid-turn. Enable `advisor` in the `multiagent` block, then disable `subagents` and `workflows`, since both are on by default.

```python
agent = client.beta.agents.create(
    name="Backend engineer",
    model="claude-sonnet-5-6",
    system="You implement backend features end to end.",
    multiagent={
        "type": "multiagent_20261001",
        "advisor": {"type": "enabled", "model": "claude-opus-5-6"},
        "subagents": {"type": "disabled"},
        "workflows": {"type": "disabled"},
    },
)
```